**Q: Genspark's Super Agent runs entirely on Claude, with no other models involved, correct?**

Not quite. The Super Agent, which Genspark launched in early 2025, is model-agnostic by design, and different frontier models do different jobs in it. Anthropic's customer story about Genspark describes two central roles for Claude. One is the agent loop itself, where Claude decides at each step of a task which of the 150+ available tools to call next. The other is code generation: behind the AI slides, AI spreadsheets and AI documents that Genspark's users see, Claude generates the code that produces the final artifact.